**Memo to a new engineer: how our Claude Fable 5 harness delegates**

You will notice that our agent splits its work often. The agent that owns the overall task is the *orchestrator*, and the agents that it hands pieces to are *subagents*. Claude Fable 5 dispatches parallel subagents more readily than prior models, so we use them frequently, and our prompt says explicitly when delegation is appropriate. The core of that guidance is two sentences:

```text
Delegate independent subtasks to subagents and keep working while they run. Intervene if a subagent goes off track or is missing relevant context.
```

Each part has a job. "Independent" says what may be handed off. "Keep working" tells Claude Fable 5 to continue with its own work while the subagents run. The second sentence gives two reasons to step in: a subagent that has drifted, and a subagent that lacks context it needs.

Two properties of the harness support this prompt, and I ask you to preserve them when you edit it.

First, messages between orchestrator and subagents are asynchronous. That is the preferred pattern on Claude Fable 5, in place of blocking until each subagent returns.

Second, our subagents are long-lived. The one that reviews the billing module stays alive and keeps its context for the next billing subtask. Subagents that hold their context across subtasks save time and cost through cache reads, and they keep the run from bottlenecking on the slowest subagent. If you estimate the saving, look up the cache read price for the model in use, because that price differs by model.